Picking a machine for a self-hosted Claude Managed Agents worker depends partly on whether sessions attach memory stores, the Anthropic-stored files that are copied into your sandbox and synced back after changes. If they do, choose Linux or macOS. The worker opens those files using the `O_NOFOLLOW` flag, which calls for a POSIX system and rules out Windows. Then confirm that the worker can write to the memory directory, `/mnt/memory`.